While reviewing a pull request for a legal-translation tool, a senior engineer spots a rule in the request layer: any call that mentions saved glossaries gets one beta header, everything else gets another. Under that rule, starting a translation run with a glossary attached would be sent with `agent-memory-2026-07-22`.

The glossaries are memory stores, a beta feature of Claude Managed Agents that keeps text documents across sessions. The header depends on the endpoint being called, not on whether a store is mentioned. Session endpoints use `managed-agents-2026-04-01`, and attaching a memory store to a session is a session call, so it takes that header too.

`agent-memory-2026-07-22` belongs on memory store requests, such as creating a store or its memories, and sending both headers on one of those returns a `400`. On Amazon Bedrock, memory store requests also use `managed-agents-2026-04-01`.